Client-side fallback is an SDK middleware on Claude Platform, which means code registered on the SDK client that handles requests as they pass through. Its job is to retry a refused request on the fallback models that the developer lists. The feature has beta status on every platform that offers it: the Claude API, Amazon Bedrock, Amazon Bedrock (bedrock-runtime), Claude Platform on AWS, Claude Models on Google Cloud (Anthropic managed), Claude Models on Google Cloud (Google managed), and Microsoft Foundry.